Structured outputs on the Claude API are not available for Claude Fable or Claude Mythos models in a CMEK organization. The restriction covers both parts of the feature: strict tool use (`strict: true` on a tool) and JSON outputs (`output_config.format`). Requests to those models from such an organization should omit `strict` and `output_config.format`, and the application should validate the output in code.